# Briefing: catalog-resolved datasets in the fraud-detection skill

**Subject.** Many tables in the fraud-detection skill (healthcare plugin, anthropics/healthcare on GitHub) have the fetch kind `cms-catalog`, meaning that they come from the DCAT catalog at data.cms.gov.

**Rule.** The skill's `REFERENCE-DATA.md` says never to hardcode their download URLs. A title regex is matched against `https://data.cms.gov/data.json`, and the latest CSV `distribution` is used. The stated reason is that the catalog keeps the current release path even when CMS rotates the GUID.

**Provider status and ownership**

| Catalog title | Table | Detector | Cadence |
|---|---|---|---|
| `Order and Referring` | `order_and_referring` | D9 | weekly |
| `Revoked Medicare Providers and Suppliers` | `revoked_providers` | D10 | monthly |
| `Opt Out Affidavits` | `opt_out` | D14 | quarterly |
| `<Facility> All Owners` | `owners_*` | D18 | monthly |

The first table identifies providers eligible to order or refer, and the ownership tables cover HHA, hospice, SNF and hospital facilities.

**Utilization and density**

| Catalog title | Tables | Detector | Cadence |
|---|---|---|---|
| `Medicare Physician & Other Practitioners …` | `partb_by_provider*`, `psps`, `partb_by_geography` | D7 | annual |
| `Medicare Durable Medical Equipment…` | `dmepos_by_supplier`, `dmepos_by_referrer` | D15 | annual |
| `Medicare Part D Prescribers - by Provider` | `partd_by_provider` | D16 | annual |
| `Market Saturation & Utilization State-County` | `market_saturation_county` | D17 | semiannual |

The D7 tables are Part B utilization benchmarks, and the D17 table sets provider density against beneficiaries. D7 also takes PECOS enrollment and a specialty map from the catalog each month, in `ffs_enrollment` and `taxonomy_crosswalk`.